**Quality Checklist: sample queries and SQL dialect**

The data-context-extractor skill's Quality Checklist includes two checks on the queries in a generated company-specific data analysis skill, to be made before delivery. Each domain needs at least 2-3 sample queries, and the SQL must use correct dialect syntax. Dialect matters because the skill names several common warehouses: BigQuery, Snowflake, PostgreSQL/Redshift and Databricks. The skill belongs to the data plugin in Anthropic's anthropics/knowledge-work-plugins repository.